Priya, an equity research assistant, sends four quarterly earnings PDFs to separate model calls and pastes the answers into one long text file. Halfway through, she can no longer tell whether a Mac revenue figure belongs to the first or the second quarter.

The Claude Cookbook recipe "Using Haiku as a sub-agent" (published March 13, 2024) shows a layout that avoids this mix-up. There, Claude Haiku 5.5 sub-agents, the model calls that handle extraction, pull information from Apple's 2023 earnings PDFs, and Claude Opus 5.5 writes the final response. In the sample run, the extractions appeared one after another, each wrapped in an XML tag whose attribute names the quarter:

```xml
<info quarter="Q2">…</info>
<info quarter="Q1">…</info>
```

Priya can label each extraction the same way, so every figure stays tied to the document it came from.